# Devices, messages, handlers and display classes in the Zoom Video SDK for Windows

Anthropic's knowledge-work-plugins GitHub repository contains a partner-built Zoom plugin, and that plugin ships an API reference for the Zoom Video SDK on Windows. The reference sorts the SDK's classes into groups by purpose. This passage covers several of those groups.

The device group has four members. A camera is represented by `IZoomVideoSDKCameraDevice`, a microphone by `IZoomVideoSDKMicDevice` and a speaker by `IZoomVideoSDKSpeakerDevice`. The fourth, `IVirtualBackgroundItem`, is a virtual background item and is listed with the devices.

A second group, session and messages, holds the objects that carry text and telephone information. `IZoomVideoSDKChatMessage` is a chat message. Transcription uses two classes: `ILiveTranscriptionLanguage` for a transcription language and `ILiveTranscriptionMessageInfo` for a transcription message. Dial-in information comes as `IZoomVideoSDKSessionDialInNumberInfo`, and phone country information as `IZoomVideoSDKPhoneSupportCountryInfo`.

Six classes make up the handler group. `IZoomVideoSDKPasswordHandler` is the password handler, and `IZoomVideoSDKRecordingConsentHandler` deals with recording consent. Two concern cameras: `IZoomVideoSDKCameraControlRequestHandler` for camera control requests and `IZoomVideoSDKRemoteCameraControlHelper` for remote camera control. The remaining pair are `IZoomVideoSDKProxySettingHandler` for proxy settings and `IZoomVideoSDKSSLCertificateInfo` for SSL certificate information.

The canvas and actions group contains `IZoomVideoSDKCanvas`, which is the canvas for both video and share, along with `IZoomVideoSDKShareAction` for a share action and `IMonitorListBuilder`, a monitor list builder. One class stands alone as a utility: `IVideoSDKVector`, the SDK's vector collection. It connects to the device group in practice, since the video helper's `getCameraList()` method returns the available cameras as an `IVideoSDKVector<IZoomVideoSDKCameraDevice*>*`.